A subagent archived on Tuesday shows up as a failure in a Friday cron job in Claude Managed Agents (beta) when Friday's trigger arrives. That trigger writes a failed run and pauses the scheduled deployment. Getting the job back means dropping or swapping the subagent through an agent update, then updating the deployment with the unchanged agent ID in `agent`, and finally unpausing. The middle step matters because a deployment stays on its agent version when the agent changes. The failed run's `error.type` in this situation is `agent_archived_error`.